In a weather-chart service written in Go, two files set a container value on requests to the Claude API, one through a beta type and one through `MessageCreateParamsContainerUnion`. After an update to the latest Go SDK version, only the first file fails to build, although both spell the field `OfContainers`.

The difference is expected. In beta unions (types that hold one of several variants), the latest version renames `OfContainers` to `OfContainer`, while older v2 versions keep the `s`. `MessageCreateParamsContainerUnion` is not part of the rename and still uses `OfContainers`. The developer therefore edits the beta file and leaves the other one untouched.

No constructor is named after this field in v2, so the field name is the only thing to change. If Go reports `undefined` or `unknown field` for it on a beta union, try the other spelling.